Managed Agents on Claude Platform applies compaction to every session without being asked. Compaction, the summarizing of older context, is always on in that product and compacts the session's conversation history to fit the context window. This differs from the Messages API, where threshold compaction is a beta feature that a request must opt in to with a `compact_20260112` edit.